When a pipeline uploads a plugin version while a different upload to the same plugin is still running, the Claude Enterprise Plugins API rejects the request. The same happens while someone's change of the served version (the version members get) is underway. Sending the upload again after a brief wait is the remedy. This condition shows up on `POST /v1/organizations/plugins/{plugin_id}/versions` as status `409` without any `error_code`.